Creating a plugin submission, submitting it, publishing, relisting, and switching on auto-publish all have a shared requirement in Anthropic's directory: the developer portal must first confirm that you can push to the plugin's GitHub repository. It gets the answer from GitHub, for the account you connected on claude.ai. An attempt at any of these actions halts without that confirmation. This gate is the portal's check of GitHub push access.